At a manufacturing company with many departments, the admin responsible for Claude wants sales staff to receive one set of specialized tools and plant managers another, without asking each person to install anything by hand. His developers keep their internal work on GitHub.

Anthropic's Cowork update of February 24, 2026 gave admins more control over which plugins their teams can access. Plugins are what turn Claude into specialized agents for a role or department. The controls included org-specific marketplaces, per-user provisioning, auto-install, and private GitHub repositories as plugin sources. That last option was in private beta at the time of the announcement.

The same update overhauled connectors, which link Claude to tools a company already uses. It brought an improved directory, streamlined admin controls, and easier management of which connectors are bundled into plugins.